Rafael, a backend developer, types out every Claude Code slash command to its last letter before submitting it, because he isn't sure what happens if he stops halfway.

The extra keystrokes are usually unnecessary. As he types after `/`, Claude Code filters the command menu, and when a suggestion is highlighted, pressing `Enter` runs that suggestion. For example, `/adddir` highlights `/add-dir`, and `Enter` runs `/add-dir`.

Two cases need care. After a typo nothing is highlighted, so `Enter` submits the text as typed and Claude Code reports "Unknown command". Hidden commands such as `/heapdump` are not listed for a partial name and need the full name. The rules that decide what gets highlighted (a match on a name or alias, ignoring `:`, `_` and `-`) require Claude Code v2.1.236 or later.